Curators at a natural history museum want a Claude-based guide to answer questions from the collection database. The database vendor already publishes a server that speaks Model Context Protocol (MCP), and the museum's developer had begun rewriting each of its capabilities as a separate hand-made function.

Claude Platform has a feature for this case: the MCP connector, which connects Claude to MCP servers. It belongs to tool use, the broader ability of Claude to call external tools and APIs, and it fits here because the vendor's capabilities are already offered over MCP.

The alternative is for the developer to build an MCP client of their own. That route is covered by the Model Context Protocol guide to building a client, at https://modelcontextprotocol.io/docs/develop/build-client. Functions that exist only in the museum's application can still be defined as custom tools with an `input_schema`.